**I'm about to have Claude help me build a skill in Cowork. Anything I should prepare? I was planning to give it a quick general description and let it fill in the rest.**

Plan on being more specific than that. When you build a skill (a reusable playbook for one kind of work) in Claude Cowork, Claude asks a few questions:

- What should the skill do?
- When should it trigger?
- What does good output look like?
- What resources should inform the skill?

Answer each one as precisely as you can, and point Claude at real material: actual examples of the work, the templates you really use, and outputs you produced before. Gathering those ahead of time is the most useful preparation.